The bar-prep-questions skill of the law-student plugin in Anthropic's claude-for-legal repository specifies how questions are chosen and delivered in a session. Claude reads `session_history`, the record of earlier sessions, and weights the new questions toward subtopics the student has missed before. Questions are presented one at a time. After each, Claude shows the correct answer and explains why each wrong answer is wrong, applying the skill's jurisdiction handling rules on where majority and state rules differ.